Functionize MCP is a plugin listed in the Claude marketplace on claude.com. According to its listing, it connects Claude to the hosted Functionize MCP server and bundles skills for driving that server well. The bundled skills cover three areas of work: test authoring, session management, and agent-orchestration workflows.